**Interview questions on `ant` CLI profiles, with model answers**

A platform team uses these questions to check that candidates understand how `ant`, the Claude Platform CLI, keeps sign-ins.

**"You type `ant auth login` with no flags. Where does the sign-in go?"**
Under the active profile. The CLI stores every sign-in under a profile, and any command that names none, a sign-in included, uses the active one. That is `default` until another profile is made active.

**"What makes another profile active during sign-in?"**
Naming it, either with `--profile` or with the `ANTHROPIC_PROFILE` environment variable.

**"Which files appear on disk?"**
Signing in writes `credentials/<profile>.json`, and a profile's first sign-in also creates `configs/<profile>.json`. Both sit under `$ANTHROPIC_CONFIG_DIR`, which has an OS-specific default.

**"A colleague logs out and back in, hoping to land in a different workspace. Does it work?"**
No. `ant auth logout` removes the active profile's stored credentials, but the profile still remembers its organization and workspace and applies them to later sign-ins. The colleague can change the profile's organization or workspace and sign in again, or use a new profile. `ant auth login --profile work` creates `work` when it doesn't exist yet.

**"Name the other two logout forms."**

```bash
ant auth logout --profile work
ant auth logout --all
```

The first revokes the named profile's tokens on the server and deletes its credential. The second revokes tokens on the server and removes every profile and credential, so the saved organization and workspace settings go too.